**Q: One of our customers has a Claude Team plan and another uses Claude through Bedrock. I assumed both could use linked billing with our app, since they're already paying for Claude. Can they?**

Neither arrangement can be linked. Linked billing, the beta feature that lets a customer connect its organization to your app and pay Anthropic for usage, works only for a Claude Console organization that Anthropic bills directly. Three groups are excluded:

- Customers who get Claude through a cloud provider, such as Bedrock, Vertex AI, or Foundry.
- Claude subscription plans: Pro, Max, Ultra, Team, and Enterprise.
- Claude Console organizations that pay through the AWS, Google Cloud, or Azure marketplace.

The last group is easy to miss, because having a Console organization isn't sufficient when a marketplace handles the payment.